A platform engineer at a logistics company sends all model traffic through an internal gateway, which exposes a Claude model under the in-house name "team-large". Claude Desktop can't tell which model that name stands for, so the engineer has been thinking about renaming the alias on the gateway.

For third-party (3P) deployments, Claude Desktop v4.29.0 (2026-10-27) made the rename unnecessary by adding `behavesAs` to `inferenceModels` entries. The key names the Claude model behind a gateway alias, or behind any other Model ID that Claude Desktop can't identify. With `behavesAs` set on the "team-large" entry, that ID gets the named model's effort levels and limits.

The engineer should warn colleagues about one side effect. As soon as any `inferenceModels` entry sets `behavesAs`, sessions ignore the `modelPicker` setting in people's own Claude Code settings.